**Tagging a project right after it's created**

A script that sets tags on a brand-new project through the Claude Admin API (project tags, in beta) may find that the project isn't found at first. That state lasts a short time, and the caller is responsible for repeating the request, because no automatic retry comes from the SDK. The error seen in this window is `404`. It is the only project `404` to resend; all others should be left unretried.